**Q: What's the edit-and-test loop for hook changes in Claude Code?**

The plugin-dev plugin's hook-development skill gives a five-step procedure. It includes a restart because Claude Code loads hooks when a session starts, so an open session does not pick up your changes.

1. Edit the hook configuration or scripts.
2. Exit the Claude Code session.
3. Restart with `claude` or `cc`.
4. The new hook configuration loads.
5. Test the hooks with `claude --debug`.

The `--debug` flag in the last step turns on debug mode, where you can look at hook registration, execution logs, input/output JSON and timing information.